An event-planning startup writes its whole backend in C#. When the team decided to try Claude agents for assembling venue shortlists, one engineer sketched a small sidecar service in another language, on the guess that .NET had no official way in.

The sidecar is unnecessary. Anthropic's official C# SDK supports Managed Agents, a beta feature of Claude Platform, from the same `AnthropicClient` that sends ordinary messages. The entry points are:

- `client.Beta.Agents` for agents
- `client.Beta.Sessions` for sessions
- `client.Beta.Environments` for environments

Related namespaces are available alongside these three. Because Managed Agents is in beta, each of these paths runs through `client.Beta`, unlike non-beta features such as `client.Messages` or `client.Models`, which hang directly off the client. The startup can keep its agent code in the existing C# solution.